Mei, a site reliability engineer, wants to know how precisely she can target a guardrail for Claude before she commits to a tool. She needs to match specific text patterns, and she needs to know at which moments a rule can apply.

Hookify, a Claude marketplace plugin, configures each rule with YAML frontmatter, which is a block of YAML settings at the top of a markdown file. Rules support regex pattern matching, so a regular expression decides what text a rule catches. That matching works across four event types:

- bash commands
- file edits
- user prompts
- session stops

For Mei, this means one rule can match a pattern in a shell command while another matches a pattern in an edit to a file. Others can apply to submitted prompts or to a session stopping.